# Design note: exposing an upstream system through MCP Events

This note covers the server side of MCP Events, the Beta MCP extension (protocol revision `2026-07-28` or later) through which clients subscribe to upstream activity. The running example is a server in front of an email system.

## Advertising

The server lists the extension in the capabilities that it returns from `server/discover`. The `listChanged` flag is set if the server sends `notifications/events/list_changed`:

```jsonc
{
  "result": {
    // Other fields...
    "capabilities": {
      "extensions": {
        "io.modelcontextprotocol/events": {
          "listChanged": true,
        },
      },
    },
  },
}
```

## Describing event types

The response to `events/list` holds each event type along with three descriptors: `inputSchema` for subscription arguments, `payloadSchema` for the delivered data, and `delivery` for the supported modes. Schemas should only grow additively. A change that would break existing subscribers is published under a new event name.

## Sizing payloads

A payload should contain enough to identify and triage the event, and little more. For a new email, the sender, the subject and an ID are sufficient. The client fetches the full message with tools when it needs the content.

## Choosing identifiers

Two values in each delivered event should come from the upstream system. The `eventId` should be the upstream's own stable ID for the event, which allows clients to deduplicate. The cursor, an opaque marker that the client stores and later sends back, should encode the position in the upstream, which allows clients to resume where they stopped.